**Claude Code's sandbox and read-only folders over SSH**

Claude Code's sandbox, on an SSH host where it runs, keeps shell commands from Claude's Bash tool from writing under an `allowedWorkspaceFolders` path whose `mode` is `ro` in Claude Desktop's policy. It may fail to stop commands in a folder listed through a symbolic link. List each read-only folder by its real path, and keep it outside writable entries. Two things fall outside the sandbox's coverage: commands named in Claude Code's `sandbox.excludedCommands`, and any path containing a double quote or one of `* ? [ ] ( ) { } | +`.